# The MessageBatch object in the Claude API

The Message Batches API lets a developer submit many Messages API requests together. A call to `POST /v1/messages/batches` starts processing immediately, and the response is a `MessageBatch` object that describes the batch as a whole.

Two fields identify the object. Its `type` is always the string `"message_batch"`. Its `id` is a unique identifier such as `msgbatch_013Zva2CMHLNnXjNJJKqJ2EF`, although the format and length of IDs may change over time.

The current stage of the batch appears in `processing_status`, which holds exactly one of three values: `"in_progress"`, `"canceling"` or `"ended"`.

Five timestamp fields, all RFC 3339 datetime strings, record the life of the batch. Two of them always carry a string:

- `created_at` is the moment the batch was created.
- `expires_at` is the moment the batch will expire and end processing, which falls 24 hours after creation.

The other three can be null, because each marks an event that may not have happened:

- `ended_at` is specified only once processing ends. Processing ends when every request in the batch has succeeded, errored, been canceled or expired.
- `cancel_initiated_at` is specified only if cancellation of the batch was initiated.
- `archived_at` gives the time at which the batch was archived and its results became unavailable.

The definition of `ended_at` deserves attention, since it describes completion and makes no promise of success. A batch in which some requests errored and others expired still receives an `ended_at` value, because each of its requests has reached one of the four final outcomes.